**Commercial Terms of Service and Claude Science**

Anthropic's Commercial Terms of Service apply to Claude Science on Team and Enterprise plans. Under them, Anthropic "may not train models on Customer Content from Services," and it may use content to improve its models only when the organization expressly chooses to allow that. As between the parties, and to the extent permitted by applicable law, the organization "retains all rights to its Inputs" and "owns its Outputs." Outputs include the analyses, code, and results that researchers produce with Claude Science.